**Q: I've now put in the minimum time for the next role on the MCP contributor ladder. That means the promotion is mine, right?**

No. Under SEP-2148, "MCP Contributor Ladder" (created 2026-01-15, status Final), the Model Context Protocol project treats minimum timelines as floors, not targets. Reaching the minimum makes you eligible for consideration, and it creates no entitlement to advancement. Take the Maintainer role: being a Member for 6+ months is one item on the nomination checklist, alongside sustained high-quality contributions, demonstrated leadership, a sponsor who is a Maintainer or Core Maintainer, and approval by Core Maintainers. Six months as a Member does not make anyone a Maintainer automatically. SEP-2148 records the design as it was accepted and does not reflect changes made after finalization.